**Q: We're moving our memory-tool agent to Claude Opus 5.6. The Claude API always warns Claude just before context editing wipes tool results, so nothing should get lost, right?**

Not on that model. With Claude Opus 5.6 and Claude Sonnet 5.6, the API doesn't send the warning that tells Claude to save important information as the context approaches the clearing threshold of context editing (beta). The memory tool itself still tells Claude to save progress while working, but the extra notice ahead of clearing is absent.

So test it: run your workflow on Claude Opus 5.6 and check whether Claude writes what it needs to its memory files before the results are cleared. If details from a particular tool go missing, add that tool's name to `exclude_tools` in the tool result clearing configuration.